**Overriding the built-in Explore subagent in Claude Code**

A user or project subagent named `Explore` overrides Claude Code's built-in Explore, the agent that searches and analyzes codebases, and keeps its own `model` field. Defining it with `model: haiku` runs exploration on a lower-cost model:

```markdown
---
name: Explore
description: Searches and analyzes the codebase without making changes.
tools: Read, Grep, Glob
model: haiku
---

You search the codebase and report what you find.
```

One exception applies. On a self-hosted runner with `--trust-workspace false`, Claude Code v2.1.349 and later ignore a project subagent that has a built-in name.